Disk usage keeps climbing on the MCP server that Kwame operates for an accounting firm, because it stores every finished report job forever. He fears that deleting old jobs would break the protocol for clients that ask about them later.

The MCP Tasks Extension allows the cleanup. SEP-2663 (Final status, created 2026-04-27) states that servers are not required to retain tasks indefinitely. A server that has purged an expired task is compliant if it returns an error saying the task cannot be found. The SEP's examples use code `-32602` for both messages: "Failed to retrieve task: Task not found" and "Failed to retrieve task: Task has expired".

```json
{
  "jsonrpc": "2.0",
  "id": 71,
  "error": {
    "code": -32602,
    "message": "Failed to retrieve task: Task has expired"
  }
}
```

Kwame purges expired tasks and answers later lookups with the not-found error. Authoritative requirements are in the current specification, since the SEP is a historical record.